**Currency converter tool, Claude API. Unsupported currency code comes in. Return an empty string or "failed"?**

Neither gives Claude anything to work with. The recommended practice for tool errors is to handle them gracefully and return an informative error message, so that Claude can adapt. An empty string hides the fact that something went wrong, and "failed" hides the reason.

Say what the problem was and, where you can, what would work:

```text
Currency code "EURO" is not supported. Supported codes: USD, EUR, GBP, JPY.
```

A message like that contains what is needed for a next step, whether that is calling the tool again with `EUR` or telling the user which currencies are available. Apply the same approach to other failures in the tool, such as a rate service that did not respond.